Eight `BetaWebhookSession...EventData` types in the Claude API's beta webhooks describe what happens to a session:

- `BetaWebhookSessionCreatedEventData`: created
- `BetaWebhookSessionPendingEventData`: pending
- `BetaWebhookSessionRunningEventData`: running
- `BetaWebhookSessionIdledEventData`: idled
- `BetaWebhookSessionRequiresActionEventData`: requires action
- `BetaWebhookSessionUpdatedEventData`: updated
- `BetaWebhookSessionArchivedEventData`: archived
- `BetaWebhookSessionDeletedEventData`: deleted

Each one is an event data object. They are distinct from the session status types and the session thread types, which have their own names.